"Which run was the one with gentler endings?" The maker of a Claude-based bedtime-story app keeps asking this, and is tempted to rename test folders to something memorable.

Renaming would hide the run. The claude-api skill's report builder accepts only `baseline` or `v<N>` as directory names for variants (tested versions of the app) and silently skips any other name. The readable name belongs in `change.md`, the file where a non-baseline variant records what changed and why. Its first non-heading line becomes the variant's one-line description in the eval report.

So the directory stays `v3`, and `v3/change.md` begins like this:

```markdown
# v3

Gentler endings for stories aimed at younger children

The system prompt now asks for a calm final paragraph.
```

The heading is skipped, and the "Gentler endings" line is used. If the variant has the optional `summary.json`, that file carries its own `description`.